Zoom requires that `exp - iat >= 2 hours` in a Meeting SDK signature, according to the Zoom plugin's authorization reference, meaning that expiration must come at least two hours after the issued-at time. A token can meet that rule and still expire 10 seconds after it is generated, provided the gap is created by moving the earlier timestamp backward.

```javascript
const iat = Math.floor(Date.now() / 1000) - 7200;
const exp = Math.floor(Date.now() / 1000) + 10;
```

That is why the reference backdates the `iat` claim by 2 hours while keeping `exp` close to the present.